A second-year elementary teacher receives three student sheets for a reading lesson, each carrying a group name. As she reads Claude's delivery message, she needs to know which sheet is meant for which level so she can hand them out correctly.

Anthropic's k12-lesson-differentiation skill, published in the anthropics/k12-teacher-skills repository, tells Claude how to refer to these sheets in its closing chat message. The skill produces three tier documents, for students below, at and above grade level. When the message that delivers them mentions the sheets, Claude uses their group names and notes the association with the level once. The skill's example of that association is "Group A = below grade level". Having read it once, the teacher can match the group names in the rest of the message to the levels they stand for.